**Code review: a shell script that fetches a Claude API federation issuer**

The script under review should retrieve one federation issuer (a registered external OIDC identity provider) through the Claude API's beta Get Federation Issuer endpoint. The submitted version:

```bash
# ADMIN_KEY holds an Admin API key
curl https://api.anthropic.com/v1/organizations/federation_issuers/github-actions \
    -H "Authorization: Bearer $ADMIN_KEY"
```

**Blocking: the credential is the wrong kind.** Admin API keys are not accepted here. The bearer value needs to be an OAuth access token carrying the `org:admin` scope.

**Blocking: the path holds a name.** The last segment is the `federation_issuer_id` path parameter, a string holding the issuer's ID. `github-actions` is the sort of value found in the issuer's `name` field. An ID is recognizable by its `fdis_` prefix, for example `fdis_01SDCCSbTxrXDpWc1phhtcfK`.

**Not blocking: the headers.** The script sends neither `anthropic-version` nor `anthropic-beta`. Both are optional for this endpoint, so their absence is allowed. The first takes a string and the second takes an array of AnthropicBeta values. The revision states a version explicitly.

Revised script:

```bash
curl https://api.anthropic.com/v1/organizations/federation_issuers/$FEDERATION_ISSUER_ID \
    -H 'anthropic-version: 2026-10-21' \
    -H "Authorization: Bearer $ANTHROPIC_API_KEY"
```

Please add a comment above the command saying that `$ANTHROPIC_API_KEY` must contain the `org:admin` OAuth access token despite its name, and that `$FEDERATION_ISSUER_ID` must contain an `fdis_` ID.